**Where Claude's diligence work product ends up**

A deal team that wants its data room document index in Excel and its diligence summary in Word gets those formats in Claude Cowork by connecting Microsoft 365. A team that wants the results filed in the matter workspace has another option, which writes the summary, the issues list, and the document index back there: the iManage connector.